**Checklist: before deleting a memory from a Managed Agents store**

Memory stores (beta) hold what a Claude Managed Agents agent remembers between sessions. Removing one memory takes a single call in the Python SDK, where `mem` is the memory and `store` is its store:

```python
client.beta.memory_stores.memories.delete(
    mem.id,
    memory_store_id=store.id,
)
```

Go through these four checks first.

1. **Know what stays behind.** Each change to a memory wrote an immutable memory version, identified as `memver_...`. Those versions belong to the store, so the delete call leaves them in place. The old text can still be read from history for as long as its versions are retained.

2. **Decide whether the text must leave the history too.** Deletion does not do that job. Redact, one of the version endpoints, scrubs content out of a historical version and preserves the record of who did what and when. A version that is the current head of a live memory cannot be redacted, so write a new version or delete the memory before redacting the old one.

3. **Look at how the memory got this way.** The version endpoints also show who changed what and when, and let you inspect an earlier snapshot. If one bad edit spoiled a useful memory, rolling back may suit you better than deleting it.

4. **Plan the way back.** No dedicated restore endpoint exists. While the memory is live, you roll back by retrieving the version you want and writing its `content` with `client.beta.memory_stores.memories.update()`. After deletion, you write that content with `client.beta.memory_stores.memories.create()`, which is possible only if the version is still retained.